`rbac_group_managed_settings_not_found` has a specific meaning when it arrives on a retry. Suppose a call to Delete RBAC Group Claude Code Managed Settings returned `503`, a status after which the write may have applied. If the repeated request then returns `404` with this error code, the RBAC Group's Claude Code managed settings are gone. The endpoint is part of the beta Claude Code Managed Settings API, available to Claude Enterprise organizations only.